A new engineering manager is building an on-call guide for her team and wonders whether it is worth keeping a long write-up of a past incident, since the exact failure will probably never repeat. Anthropic's On-Call Kit (GitHub repository anthropics/oncall-kit) answers this by example. Its triage reference for deploy and rollout problems, `skills/triage/references/deploy-rollout.md`, contains a worked long investigation written in journal style. The incident is fictional: INC-142, "deploy-status webhook went dark," in which the channel announcing deploys fell silent while deploys kept landing. The file explains that it is kept "because the *shape* of the investigation recurs even when the specifics don't." The write-up moves through the symptom, paper checks, a humbling finding about testing, an evidence detour, the root cause and verification, so a reader can reuse the sequence on a different failure.